A charity bookshop photographs donated books and wants Claude to list them. The volunteer developer has to tell the board what 1,000 photos will cost in image input.

The method is one multiplication: the image's visual-token count (its number of 28×28-pixel patches) times the model's input-token price. A 1000x1000 px photo is 1,296 tokens on either of Claude's resolution tiers.

- Claude Haiku 4.5 (standard tier, $1 USD per million input tokens): about $1.30 USD for 1,000 photos at 1000x1000 px.
- Claude Opus 5.6 (high-resolution tier, $4 USD per million input tokens): about $5.18 USD for the same 1,000 photos.
- Claude Opus 5.6 with 3840x2160 px photos, at 4,784 tokens each after downsizing: about $19.14 USD for 1,000.

Sending 1000x1000 px photos instead of 3840x2160 px ones therefore removes most of the image cost on Claude Opus 5.6.